**Q: I typed "Plan my week" and Claude went through everything in my calendar and mail. How do I get it to concentrate on what I care about?**

Add your priorities and a clear timeframe. Claude searches connected calendars and email more effectively when it has clear parameters. "Plan my week" on its own searches all meetings and emails, which is what you saw. Compare that with "Plan my week, focusing on client meetings and budget proposal items," which tells Claude exactly which calendar entries and email threads to prioritize. Naming the dates, such as October 21-25, settles the timeframe as well.